**New to production APIs, sorry if this is basic. Claude in Microsoft Foundry sometimes answers `429 Too Many Requests`. Is the fix in my code or in my Azure account?**

It can be both. The status means that you exceeded your rate limit, and there are two remedies. On the code side, add retry logic with exponential backoff: when a 429 arrives, wait before resending, and make the wait longer after each further failure. On the account side, consider requesting a rate limit increase through the Azure portal or Azure support. Write the retry logic without relying on Anthropic's token rate limit headers, such as `anthropic-ratelimit-tokens-reset`, because Foundry does not include them in its responses.